"We have the agreement with Anthropic, so we're covered," says the operations lead at a dental-practice reminder service. The service's Claude organization processes protected health information (PHI), the company has a Business Associate Agreement (BAA) with Anthropic, and it hopes to let dental groups hold their own safety data.

The feature for that is Enterprise Frontier Safeguards (EFS), which places a customer's safety data in a bucket that the vendor or the customer holds. On Claude Platform, however, accepting the terms gives EFS access only to organizations that don't process PHI. A BAA with Anthropic doesn't alter this rule. Since this organization processes PHI, accepting the terms won't give it access, and the service shouldn't promise EFS to the dental groups on the strength of its BAA. Offering EFS is in beta and also needs Anthropic's approval.